**Q: I have the ID of a resource on a Managed Agents session. What are the Python calls to fetch, modify or remove just that one?**

Three beta methods on `client.beta.sessions.resources` in the Anthropic Python SDK cover this, all aimed at `/v1/sessions/{session_id}/resources/{resource_id}`:

- `retrieve(resource_id, *, session_id)` uses GET and returns `ResourceRetrieveResponse`.
- `update(resource_id, *, session_id, **params)` uses POST and returns `ResourceUpdateResponse`.
- `delete(resource_id, *, session_id)` uses DELETE and returns `BetaManagedAgentsDeleteSessionResource`.

Each has its own return type. Pass the resource ID first and supply `session_id` as a keyword argument, even though the session appears earlier in the URL.

```python
res = client.beta.sessions.resources.retrieve(resource_id, session_id=session_id)
client.beta.sessions.resources.delete(resource_id, session_id=session_id)
```